**Connect single sign-on** isn't a required step in the Claude for Government tenant setup wizard, yet skipping it leaves members unable to sign in. Single sign-on here means the connection between the tenant and the agency's identity provider. Until that connection exists, only tenant administrators and Primary Owners can get in, and they do so with a single-use link that the sign-in page emails on request.